**Briefing: intake shortcuts that damage the quote**

In Anthropic's Claude for Manufacturing plugin, the customer-inquiry-intake skill structures a customer inquiry, and the `quote-build` skill works downstream of it. The intake skill rules out four shortcuts, each because of what it does to the estimator or to `quote-build`.

**Averaging quantities.** Claude is told never to average a range or a set of price breaks. Setup cost amortizes across quantity, meaning it is spread over the units in the run. That is why unit price drops with volume and why quantity breaks exist at all. Turning 100, 500 and 1,000 into 533 destroys the thing `quote-build` is for.

**Resolving a conflict quietly.** When two documents or pages give different values for a field, Claude is told not to settle it by taking the later one, the stricter one or the one in the document that looks more official. The estimator makes the pick, and `quote-build` then quotes against one value while naming the other explicitly.

**Guessing a tolerance.** Feature type, typical practice and neighboring dimensions on the print are all forbidden grounds for supplying a tolerance. A `specs` entry lacking a source reference is rejected by the contract for those entries, and `quote-build` blocks on it. The skill explains that a tolerance without a source is an inference, and that inferences get priced and then contractually committed to.

**Merging the problem lists.** Fields that nobody stated (missing) and fields on which two sources disagree (ambiguous) must not be collapsed into a single list. If they are, the estimator has to re-sort the list before doing anything, which restores the work the intake was supposed to take away.